A research director at a small brokerage is planning review time for her team's first full write-up on a newly covered stock, and she wants to know how large the finished document should be. Her team uses the initiating-coverage skill from the equity-research plugin in Anthropic's GitHub repository anthropics/financial-services. Task 5 of that skill, Report Assembly, answers her directly. It specifies a final DOCX equity research report of 30-50 pages, with 30 as the minimum, and 10,000-15,000 words, with 10,000 as the minimum. The report embeds 25-35 charts as PNG or JPG images and 12-20 comprehensive financial tables. Density is set at 60-80% page coverage. Task 5 must not start unless Tasks 1-4 are complete, because it assembles their research, model, valuation and charts. The repository stages every output for human sign-off, so her review is expected.